**Exit 0 when the server has no need for a runner**

When a session has ended or is paused, or a work order has been superseded, the server can refuse an on-demand runner as unneeded. That refusal used to end the runner with exit code 1. From Claude Code 2.1.321 onward it ends with exit code 0. The change applies to on-demand runners of Claude Code's self-hosted runner.